# Questions and answers: prompt caching inside Claude API agent loops

**Do I have to mark server tool results for caching myself?**
No. When Claude uses a server tool such as code execution, web search or web fetch, the Claude API adds a breakpoint to the result before the agentic loop's next iteration. Subsequent iterations in that request then read the lengthening prefix from cache.

**Does that happen on every request?**
It happens only if the request already carries a `cache_control` marker, the field that sets a prompt-caching breakpoint. One marker is sufficient, and a request with none gets no automatic breakpoint.

**Will the automatic breakpoint inherit my 1-hour TTL?**
It won't. Its lifetime is always the 5-minute default, regardless of your own settings. The writes are counted in `cache_creation.ephemeral_5m_input_tokens` in the response `usage`, which is why 5-minute writes can be listed when all of your markers are 1-hour.

**Can the loop start small and pick up tools later without a cache miss?**
Yes. Cache a small always-loaded set, apply `defer_loading` to the other tools, and let Claude find them through tool search. The same cache hit carries across all turns.

**Is it safe for thinking blocks if my Go, C#, Java or PHP client changes tool choice between turns?**
Yes. Changing `tool_choice` keeps thinking blocks valid even though it invalidates the messages cache. The name is `ToolChoice` in Go and C#, and `toolChoice` in Java and PHP. Changing the effort level likewise leaves thinking blocks valid, including when the cache is invalidated.